**Worked example: piloting Claude in two departments**

An admin has completed Claude's setup and begins Phase 1 (Pilot) with Finance and Sales. The aim of this phase is to validate the configuration and produce the first proof points with a small group of champions, the adopters who lead their peers.

**Recruiting.** A pilot needs 1–2 champions per department. The admin checks the per-user activity data from Anthropic for power users and asks both function leads for nominations. One nominee uses a different AI tool daily. She qualifies, because value from any AI tool counts, provided she will build and experiment for her team and is trusted by admins to gather feedback and surface blockers. The admin mixes technical and non-technical people and adds a sceptic, because all-enthusiast pilots produce false positives. The general target is 1 champion per 25–50 users.

**Admin setup.** The admin enables the initial connectors (Claude's access to team tools) org-wide, ordering security review by risk tier with read-only first, a common choice. Next come the pilot group's governance posture for skill and plugin sharing, 2–3 success metrics with feedback loops such as a pulse survey, and the launch announcement.

**Champion work.** Champions install and try Anthropic's pre-built function plugins for their departments, build 2–3 starter skills (task instructions for Claude) for their own work, and report what works or is blocked.

**Week 4 check.** Weekly active users exceed 70%, and the champions are willing and briefed to run workshops. Sales has documented only one repeatable use case, though, and exit requires multiple validated, documented use cases per department, so the pilot continues. Once it ends, the admin expects a revised posture, newly cleared connectors and new departments with their own champions.